Social media: low formality, high energy, low technical depth. An enterprise proposal, by contrast, is rated high on formality, medium on energy and high on technical depth, while cold outreach is rated medium, high and low on the same three scales. These ratings are illustrative rows, each with room for an example phrase, in the Tone-by-Context Matrix that the guideline-generation skill of Tribe AI's Brand Voice plugin for Claude Cowork includes in brand guidelines.